To link published claude.ai artifacts back to the migration run that produced them from Claude Design projects, compare migration IDs in the Compliance API feed (`GET /v1/compliance/activities`). Every `design_project_artifact_published` activity caused by a migration holds an ID such as "dsmg_01HX..." in `design_systems_migration_id`. That same ID appears on the activity logged when a member started the run, whose type is `design_systems_migration_started`.